**Strange one: my script wrote `not_available` to a marketplace that already showed `not_available`, and a `marketplace_updated` event appeared. Shouldn't that be a no-op?**

Usually it is. In the Plugins API for Claude Enterprise, writing the `default_installation_preference` that a marketplace already has changes nothing. You hit the one exception. When a marketplace's default has never been set, the API reports `not_available`, yet no setting is actually stored. The first write therefore counts as a change, even if the value you send is `not_available`. Repeating the same write afterward does nothing.

Any real change to the default is recorded as a single `marketplace_updated` event. You won't see an event for each plugin in the marketplace, and no plugin's `updated_at` moves, so watch for the marketplace event when tracking these changes.